**The `/context` command**

`/context` is a Claude Code slash command meant to help users debug context issues on their own. It was added in version 1.0.86 of Anthropic's agentic coding tool. Version 1.0.126 enabled it for people running Claude Code through Bedrock and Vertex, and version 2.0.8 fixed how it counts thinking blocks.

```
/context
```